A redirect URI of `http://127.0.0.1/callback`, added under the *Mobile and desktop applications* platform, is one of the settings an organization enters at **Entra admin center → App registrations → New registration** for Claude Desktop on 3P. Another is **Supported account types**, where the choice is *Accounts in this organizational directory only*. No secret is created, because the registration is a public client that relies on PKCE. What these settings produce is the desktop client app, the identity Claude Desktop signs in as for the remote Microsoft 365 connector.